# Briefing: Limits, Formats and Headers for `anthropic_beta_vault_credential`

`anthropic_beta_vault_credential` is the Anthropic Terraform provider's resource for a credential stored in a vault. Reviewers of a configuration can check it against the following constraints.

**Size limits.** The optional `display_name`, a name meant for people to read, is capped at 255 characters. The optional `metadata` map of strings holds 16 key-value pairs at most; a key may run to 64 characters and a value to 512. The same count applies to `allowed_hosts` under `auth.environment_variable.networking.limited`, which lists no more than 16 destination hosts of outbound requests that receive the credential's secret.

**Host formats.** An `allowed_hosts` entry is written as a bare hostname (`api.example.com`), a `*.` wildcard (`*.example.com`) or an IPv4 address (`192.0.2.1`). IPv6 addresses, ports, paths and URLs aren't accepted.

**Read-only values.** A credential's unique `id` looks like `vcrd_...`. The `created_at` and `updated_at` attributes are RFC 3339 timestamps. A null `archived_at` means that the credential is not archived; otherwise it states when the archiving took place.

**Beta header.** The value `managed-agents-2026-04-01` always goes in the `anthropic-beta` header, and the provider's `betas` are sent too. The resource's optional `betas` list adds further values. An edit confined to that list updates the resource in place. Should the API stop accepting a value, the remedy is to correct the list and then run `terraform apply -refresh=false`.